"Check your setup" is the third and final part of setting up Enterprise Frontier Safeguards (EFS), a beta feature, on Claude Models on Google Cloud (Anthropic managed). It comes after adding cloud resources and turning on EFS for a workspace, and it must be finished before real traffic is sent. The check has three activities: sending test requests to the EFS workspace, confirming that objects arrive in your storage bucket, and looking at the workspace's storage setting on the Workspaces page of the Claude Console.